**cache_creation_input_tokens and cache_read_input_tokens when content is too short**

`cache_creation_input_tokens` and `cache_read_input_tokens` are fields in the `usage` of a Claude API response, and they reveal when content was too short for prompt caching. Caching has a model-dependent minimum length (4,096 tokens for Claude Haiku 4.5). Content under the minimum is simply processed without caching and no error comes back, but both fields will be 0:

```json
"usage": {
  "cache_creation_input_tokens": 0,
  "cache_read_input_tokens": 0
}
```